Every five hours, a person using Claude for free gets a reset of their available capacity. Until then, each internet lookup Claude performs and each linked page it retrieves draws on that capacity. The lookups are web search and the retrievals from specific URLs are web fetch, and both contribute to the free account's usage limits. Turning web search off in conversations that need no current information conserves what remains.